**Q: We're nervous about switching everything on at once. In what order does the On-Call Kit go live?**

Phase 4 (Install) is staged, as shown in the fictional web-shop example in Anthropic's oncall-kit repository. Routines are pasted in order. The handoff routine goes first, set there for Monday 9am ET. Next is alert-watch, pointed at `#payments-alerts` in shadow mode for two weeks, which means it posts to a separate review channel, `#oncall-claude-review`, rather than the live threads. The paging routine is held back until after shadow. Status reporting stays on-demand by the kit's default: anyone who wants the current state asks in the channel.